**Support reply: keeping fast mode after Claude Opus 4.7**

Hello Priya,

You asked why your captioning service fails on `claude-opus-4-7` while an older job on Claude Opus 4.6 still answers. Both send `speed: "fast"`, the setting that requests fast mode. Anthropic removed fast mode for Claude Opus 4.7 on July 24, 2026, and from that date the setting returned an error on that model. Claude Opus 4.6 handles it differently and falls back to standard speed, which explains why the older job raised no alarm.

You have two ways forward. If standard speed is acceptable, drop the setting and stay on Claude Opus 4.7, which remained available at standard speed. If you need fast mode, move to Claude Opus 4.8 or Claude Opus 5.

The list price does not separate those two. Claude Opus 5 launched that same day at $5 / $25 USD per MTok (million tokens), identical to Claude Opus 4.8. It was released as `claude-opus-5` and described as a step-change improvement over Claude Opus 4.8, with 128k max output tokens and a 1M token context window that was the default as well as the maximum. Plan to tune it through effort, its primary steering control, which accepts `low`, `medium`, `high`, `xhigh` and `max`. The `max` level is meant for capability-critical work.

You also asked where the model runs. At launch, Claude Opus 5 was offered on:

- the Claude API
- Claude in Amazon Bedrock
- Claude Platform on AWS
- Claude Models on Google Cloud (Google managed)
- Claude in Microsoft Foundry

That list covers the model itself, so confirm fast mode availability separately for the platform you choose.

Regards,
Developer support